**The `/hooks` command in Claude Code 2.1.286**

`/hooks`, the Claude Code command for looking at configured hooks, got a new opening screen in version 2.1.286 (September 30, 2026). It began opening on a single list of all your configured hooks, grouped by event. With that layout, viewing a hook took one press of Enter where it had taken three.

```
/hooks
```